**Q: Same plugin name from several places. Which loads?**

When enabled plugins from different origins share a manifest name, Claude Code picks one for a terminal session in this order, highest precedence first:

1. A plugin whose id appears in managed settings `enabledPlugins`, as `true` or `false`.
2. An enabled session-only plugin from `--plugin-dir`, `--plugin-url`, or `CLAUDE_CODE_PLUGIN_DIRS`.
3. An installed marketplace plugin.
4. A skills-directory plugin, meaning one under `~/.claude/skills/` or a project's `.claude/skills/`.
5. A plugin synced from claude.ai.

The comparison uses the `name` in each plugin's manifest. In the Desktop app, a plugin your organization requires loads ahead of a same-named `--plugin-dir` or skills-directory plugin.